A price comparison agent for a furniture marketplace makes dozens of small lookups per session. Its developer wants old lookup results removed as the conversation grows, but she relies on prompt caching and doesn't want to give up a cached prefix just to free a few hundred tokens.

Her concern applies to tool result clearing, the `clear_tool_uses_20250919` strategy of context editing on the Claude API (beta). Clearing invalidates cached prompt prefixes, so each round should remove enough to pay for itself. The optional `clear_at_least` parameter sets a floor on the number of tokens cleared each time. In the Python SDK, with a floor of 5,000 input tokens:

```python
response = client.beta.messages.create(
    model="claude-opus-5-6",
    max_tokens=4096,
    messages=messages,
    tools=tools,
    betas=["context-management-2025-06-27"],
    context_management={
        "edits": [
            {
                "type": "clear_tool_uses_20250919",
                "clear_at_least": {"type": "input_tokens", "value": 5000},
            }
        ]
    },
)
```